**Testing**, **In review**, and **Not approved** share one editing flow for a Linked billing app (Claude Platform OAuth, beta), and a live app whose change is in review uses it too. Edit the name or homepage on the **Appearance** tab, or redirect URIs on **Settings**, then click **Save changes**. A logo saves when you upload or remove it. No dialog box asks for confirmation, and the status stays the same. During a review, the app as you edited it replaces what Anthropic is reviewing.